**Q: How do I create or delete a thread inside a Bedrock session with the Go SDK? And which ID do the thread methods want?**

The Anthropic Go SDK offers neither operation. The beta resource `client.Beta.Bedrock.Sessions.Threads` has no `New`, `Update` or `Delete`, only these three methods:

- `Get` sends GET /v1/sessions/{session_id}/threads/{thread_id}.
- `List` sends GET /v1/sessions/{session_id}/threads.
- `Archive` sends POST /v1/sessions/{session_id}/threads/{thread_id}/archive.

`Get` and `Archive` take `threadID` as their only positional ID, even though the path also contains the session ID, and they return `*anthropic.BetaManagedAgentsBedrockSessionThread`. `List` takes `sessionID` and returns a `*pagination.PageCursor` of that thread type.

```go
// listParams is an anthropic.BetaBedrockSessionThreadListParams
threads, err := client.Beta.Bedrock.Sessions.Threads.List(ctx, sessionID, listParams)

// getParams is an anthropic.BetaBedrockSessionThreadGetParams
thread, err := client.Beta.Bedrock.Sessions.Threads.Get(ctx, threadID, getParams)
```